**For our runbook: leaving individual events aside, what can be wrong with a checkpoint that makes `axt-verify` exit `1`?**

A checkpoint is the signed note that commits to the entries of your Access Transparency transparency log (beta). Checkpoint-level causes include:

- The origin is wrong, or a key built into your release has no valid signature.
- The note is malformed, for instance its root hash is not 32 bytes.
- The log shrank or cannot prove it extends your saved checkpoint. The output carries both checkpoints and the proof.
- Two signed checkpoints share a tree size but differ in root hash. Both appear in the output.
- A `--from` checkpoint file's signature does not verify under the built-in ECDSA key.
- A `--from` or `--from-trusted` file has an origin other than yours.